Claude Models on Google Cloud (Google managed) does not support five Claude API endpoints: the Message Batches API, the Models API, the Admin API, the Compliance API, and the Usage and Cost API. The Messages API, by contrast, is supported. Google operates this offering as part of Google Cloud's Agent Platform, and an integration that calls any of the five excluded endpoints needs review before it is pointed there.